`limits.event_stream_idle_timeout` controls how long a client's event stream can go without an event before a self-hosted Claude Managed Agents server closes it. The default is `10m`, and the environment variable is `CMA_LIMITS__EVENT_STREAM_IDLE_TIMEOUT`. The value must be greater than zero. This timeout concerns the stream that a client has open to the server, unlike `limits.stream_idle_timeout`, which concerns a model call's response.